`retry-after: 1` accompanies 429s from two Compliance API budgets that sit on top of the shared rate limit. One is the second request budget of the remote session endpoints (for sessions that run in the cloud). The other is the delete budget for project and file deletes in the new projects experience. In either case the value is only a minimum wait in seconds, so back off exponentially if the 429 comes back.